An alert woke Gareth at 3 a.m. for failed requests in a catalog-tagging job, yet the finished Message Batch showed those same requests as successful. His alert fires on any span with the status `ERROR`.

The Claude API can process a Message Batch request more than once. One request can therefore have several OpenTelemetry spans named `anthropic.messages.create`, each in its own trace. When an attempt fails and the API retries it, that attempt's span can have the status `ERROR` even though the request succeeds later.

The batch's results have each request's outcome, so Gareth bases his failure count on the results and reads span errors as failed attempts.

Retries also affect message text. With Full content, the setting that puts content on spans, only the trace for the attempt that produces the result has the reply and the content on tool spans.